LinkSquares, a contract plugin on the Claude marketplace, is described in its listing as "Purpose-built for legal and business teams." The same listing claims that the plugin helps those teams move work forward faster, and it credits two things for this: trusted contract data and AI-powered workflows. Both are said to be available directly within Claude. These statements are the listing's own description of the plugin.